**Registering GitHub Actions from a setup script**

A sports-statistics newsletter builds each edition in a GitHub Actions workflow that calls Claude. Its developer is scripting the organization's configuration and needs the step that makes tokens issued by GitHub Actions recognizable.

That step creates a federation issuer, the Workload Identity Federation (WIF) resource that registers an OIDC identity provider. With the Python SDK and the Admin API:

```python
client = anthropic.Anthropic()

issuer = client.organization.federation.issuers.create(
    name="github-actions",
    issuer_url="https://token.actions.githubusercontent.com",
    jwks={"type": "discovery"},
)

print(f"id: {issuer.id}")
```

`jwks={"type": "discovery"}` is the form for providers serving `/.well-known/openid-configuration` at the issuer URL, and it tells Anthropic how to fetch the signing keys. The returned ID starts with `fdis_` and goes into the `issuer_id` of a federation rule. The client must hold an OAuth token with the `org:admin` scope, since Admin API keys aren't accepted.